While debugging a market-research agent in Python, a developer finds a stray `None` in the saved message list. The code assumes that every unfinished turn produces tool results and appends them unconditionally.

The agent runs on the Claude API Python SDK's beta tool runner, `client.beta.messages.tool_runner(...)` with `stream=True`, and mirrors its history for restarts. Two `stop_reason` values mean that a turn continues: `tool_use` and `pause_turn`. The second occurs when a server-side tool hits its iteration limit. A paused turn has no tool-call response, so `runner.generate_tool_call_response()` returns `None` and no `tool_result` user turn belongs in the history for it.

```python
tool_turn = runner.generate_tool_call_response()
if tool_turn is not None:
    history.append(tool_turn)
```

The assistant message from `stream.get_final_message()` is still appended for a paused turn. Only the user-side half, the message that would carry tool results back to Claude, is skipped.